Sticky notes on his monitor are how Mateo remembers which of his company's workspaces his terminal is signed into. He builds a greenhouse-monitoring assistant for commercial growers, and before sending test prompts he needs certainty that they go through the workspace set up with the extra protections his company offers customers.

Those protections are Enterprise Frontier Safeguards (EFS), and with CLI sign-in the active CLI profile decides the workspace for a Messages API request. Mateo first signs in under a CLI profile for the EFS workspace. He then activates that profile and checks the result:

```bash
ant profile activate <profile>
ant auth status
```

`<profile>` is the name of the profile he signed in under. The check with `ant auth status` matters because a request sent through the wrong workspace can still succeed, just without EFS, so an error might never warn him.